`event.type` decides how a Python loop treats each event from a self-hosted Claude Managed Agents session, where `stream` comes from `client.beta.sessions.events.stream(session_id)`:

```python
for event in stream:
    match event.type:
        case "agent.message":
            for block in event.content:
                if block.type == "text":
                    print(block.text, end="")
        case "session.status_idle":
            if event.stop_reason.type != "requires_action":
                break
        case "session.status_terminated":
            break
```

Text blocks in `agent.message` are printed, and `session.status_terminated` always ends the loop. `session.status_idle` ends it too, except when the stop reason is `requires_action`, which marks a pause for a tool call. Only your code can answer a custom tool call or a request to confirm a tool call.